**Transcript messages or sessions that the user never started**

A Compliance API transcript may contain messages beyond the user's own exchange, or the local session list may hold a session that no Claude Enterprise user opened. For the Claude Science desktop app, both are expected. Older app versions put some of the app's own work inside the conversation's transcript as additional messages. That work can also be listed as sessions of its own, covering tasks like naming a conversation and, on newer versions, the reviewer and delegation tracks. The origin in each case is Claude Science background work.